Library complexity and enrichment at the TSS, or transcription start site, can each be inspected in their own directory after an ATAC-seq run. Complexity is shown under `deeptools/plotFingerprint/`, while TSS enrichment is shown under `deeptools/plotProfile/`. A separate `multiqc/` directory is written into the results as well. This layout is the one that the bio-research plugin's reference (anthropics/knowledge-work-plugins) describes for the nf-core/atacseq pipeline, version 2.1.2.